On the recipe blog that Lucía builds with the Claude API, headings and body text use two sans-serif faces so alike that readers would take them for one. She wants a rule for combining fonts that she can hand to the model.

The Claude Cookbook guide "Prompting for frontend aesthetics" (October 21, 2025) supplies one inside its typography-only prompt, a block in `<use_interesting_fonts>` tags that guides fonts alone. The principle is that high contrast is interesting:

```text
**Pairing principle:** High contrast = interesting. Display + monospace, serif + geometric sans, variable font across weights.
```

That line gives three routes: a display font with a monospace font, a serif with a geometric sans, or one variable font used across its weights. Lucía appends the typography block to her base system prompt after a blank line, as the guide's Python SDK notebook does with `claude-sonnet-5-5`.